**Q: How does an agent in the openshell-policy quickstart know how to ask for more network access when it gets blocked?**

The instructions ship in its sandbox image. The `sandbox/` directory of Anthropic's openshell-policy quickstart builds on the image from the `../openshell` demo and adds NVIDIA OpenShell's policy advisor guide, kept in `openshell-skills/` under the Apache-2.0 license. That guide tells the agent how to propose a rule.

Whether a proposal can succeed depends on the phase. In Discover (staging), a rule is approved only if the policy with that rule still proves inside the ceiling, the signed maximum for that kind of agent. In Run (production), proposals are off and a blocked agent stays blocked.